**I've run plant systems for years, and my instinct is that a small clock drift isn't worth hiding or smoothing over during setup. Does the Claude for Manufacturing plugin agree?**

It does. The time-configuration reference of the plugin's `onboarding` skill says that a real clock drift is worth surfacing to the plant's IT. Skew here means the difference measured when one event recorded in two systems is converted to a single timezone and compared. A skew of minutes rather than hours is read as genuine drift on a machine or server. The reference warns that overriding the measurement to match what the user asserts "throws away the only signal there is," so Claude is told to keep the measured skew and report it.